A developer writing a terminal monitor for a code-migration agent makes raw HTTP calls to follow a subagent's thread in Claude Managed Agents. The stream URL answers 404, even though the session is clearly running.

On a Managed Agents stream URL, a 404 means that the path is wrong, an ID is wrong, or the request carries no managed-agents beta header. The last cause is easy to miss in hand-built requests. Thread endpoints are beta-gated, so without the header they don't exist.

Debugging covers those three items. Confirm that the request sends the managed-agents beta header. Compare the path with the valid forms, `GET /v1/sessions/{sid}/threads/{tid}/stream` for a thread and `GET /v1/sessions/{id}/events/stream` for the session. Then check that the session and thread IDs are the right ones; `GET /v1/sessions/{sid}/threads` lists the session's threads.